**Q: Confirmed in dev tools: Claude for M365 exports never reach our collector on a private IP. What now? I don't love the idea of exposing it to everyone.**

Put the OpenTelemetry collector, or a relay that forwards to it, at a public IP address. Browsers can refuse requests from the Claude add-ins for Excel, PowerPoint, Word, and Outlook to private ranges such as `10.0.0.0/8`, because the add-in is served from the public internet.

A public address doesn't have to be open to everyone. A firewall can still limit who reaches it, and the endpoint should require the authentication header that you set with `otlp_headers`. That optional setting takes `key1=value1,key2=value2` pairs, for example:

```text
Authorization=Bearer <token>
```